A tooling lead at a game studio, Marek, heard that Claude Code can bundle many tool calls into one script. He updated, saw no change, and wonders whether he should build the studio's onboarding guide around the behavior.

The feature is Code Mode, in which Claude writes JavaScript that makes several tool calls in one step. Nothing changed for Marek because Code Mode is off by default; he turns it on by setting the `CLAUDE_CODE_EXPERIMENTAL_CODE_MODE` environment variable to `1` before starting `claude`. As for the guide, Code Mode is experimental and may change or be removed in any release, so he should describe it as something to try and not as a fixed part of the workflow. When he has praise or complaints after a trial, he runs this command in Claude Code to share them:

```text
/feedback
```